**`assume_role` when STS fails**

`assume_role` on a Claude apps gateway Amazon Bedrock upstream (Claude Code v2.1.281 or later) depends on AWS STS for signing credentials. If STS refuses or is unreachable, the gateway doesn't send the request with the upstream's own credentials. It logs the STS error with what to check, then tries the next upstream you listed. A later upstream without `assume_role` would serve the request with its own credentials, so list one only if you want that.